**Q: My coding agent scaffolded an MCP server for me. What's left before people can use it?**

First iterate on the server's tool descriptions and error handling, then test and ship it. Three steps help with the testing and shipping of a Model Context Protocol (MCP) server:

- **Test:** MCP Inspector lets you try the server's tools, resources and prompts interactively.
- **Connect:** wire the server into an MCP client through local or remote configuration.
- **Publish:** adding the server to the MCP Registry makes it discoverable.